**Five ways out of the running state**

Running is the active state of a workflow run in Claude Managed Agents (beta), where a workflow is a program an agent writes to coordinate many agents. From running, a run ends in any of five cases: the workflow completes, the agent stops the run, the run fails, its lifetime passes, or the session is archived. A run in the idle (paused) state can end too, with an agent stop or a session archive as examples.